**When I review an entry in the On-Call Kit's paging log, I can get from it to the original alert and the discussion through the Links field, right?**

Right. Links is the last of the five fields in each entry of the paging-log template in Anthropic's On-Call Kit (anthropics/oncall-kit), coming after Values, Clause, Ambiguity and Ladder. It points to three things: the alert, the thread and the incident record. The template line reads:

```
- Links: {{alert, thread, incident record}}
```

Claude appends an entry on every page or no-page decision, and Links is part of the standard entry format, so it is the field that connects a logged decision to those three references.